**A tool call blocked because a hook did not answer**

Suppose an agent built with the Claude Agent SDK tries to use a tool, the call is blocked, and Claude is told that a hook didn't respond before its timeout. The turn carries on afterward. That outcome occurs when the remaining hooks gave no output or only `allow`. Had another hook issued a denial, its reason would reach Claude, possibly with the timeout text after it. In both cases the cause is a `PreToolUse` callback that Claude Code cancelled for running past its time limit.